**Q: I've been editing pending rollup rules by passing `ruleId`, so the same trick should work on an active one in TRES Finance, shouldn't it?**

It won't. Through the TRES Finance MCP connector there is no edit for an active rollup rule, so the rule has to be recreated. A rule in PENDING status has two options: it can be edited by passing `ruleId` as a top-level field of the creation request, or it can be deleted and recreated.

Even for pending rules, the tres-rollup-rules skill in the TRES Finance plugin for Claude Code prefers creating new rules. Pending rules may be auto-approved after a delay, so an in-place edit can race with activation, and the skill tells Claude to edit one only when the user explicitly asks.